**Troubleshooting: the `ant` CLI doesn't reach Claude Models on Google Cloud (Anthropic managed)**

*Symptom.* You exported the Google Cloud variables and ran an `ant` command. The command either stopped with an authentication error, or its request went to the Claude API when you meant it for your Google Cloud project.

*Likely cause.* The installed `ant` version predates support for Claude Models on Google Cloud (Anthropic managed). Such a version pays no attention to the `ANTHROPIC_GOOGLE_CLOUD_*` variables. It then sends the request to the Claude API using some other credential you have set up, or it fails to authenticate. In the first case the command can appear to work while calling a different destination.

*Fix.* Install or update the CLI to the latest version.

*Then check the variables.* Two of them name the project and the workspace, and both the CLI and the SDK client pick them up:

```bash
export ANTHROPIC_GOOGLE_CLOUD_PROJECT="my-project-id"
export ANTHROPIC_GOOGLE_CLOUD_WORKSPACE_ID="wrkspc_01AbCdEf23GhIj"
```

A real workspace ID has the prefix `wrkspc_`. Compare yours with the list under **Settings > Workspaces** in the Claude Console. Of the three predefined IAM roles, only `roles/claude.admin` opens the Claude Console, so a developer without Console access should request the ID from someone who has it.

*Check the role as well.* Calls need `roles/claude.user` on the project. Run `gcloud config get-value project` to learn which project gcloud is using. If your account lacks the role and you have permission to change the project's IAM policy, grant it with your own project ID and email address:

```bash
gcloud projects add-iam-policy-binding my-project-id \
  --member="user:you@example.com" \
  --role="roles/claude.user"
```